**From first test run to next module: the closing sequence of `modernize-transform`**

The code-modernization plugin for Claude Code rewrites one legacy module at a time through its `modernize-transform` command. Once characterization tests and the new implementation exist, the work proceeds in this order, with `$system` and `$module` naming the system and module.

**Step 3, while iterating.** Claude runs this module's tests alone, from `modernized/$system/$module`, using the stack's test command. It shows the output and keeps fixing and rerunning until everything is green.

**Step 3, if the legacy code can run locally.** Old and new systems receive the same inputs. Outputs are saved in `analysis/$system/equivalence/legacy/` and `analysis/$system/equivalence/new/`, and the pairs are listed in `analysis/$system/equivalence/cases.json`, with paths relative to that folder and the schema taken from the top of `scripts/compare.py`.

**Before Step 4.** The whole suite runs once.

**Step 4.** Claude writes `modernized/$system/$module/TRANSFORMATION_NOTES.md`. The file maps each behavior from legacy file:lines to target file:lines, explains deliberate deviations, lists what was not migrated (dead code, unreachable branches) and why, gives the canary result (how many tests failed when the new code was deliberately broken) and the executed-case count, and sets out follow-ups for the next dependent module.

**Step 5.** The architecture-critic subagent is spawned to review the code against the target stack's best practice. Claude applies HIGH-severity feedback and lists the remainder in the notes.

**Afterward.** The next step is the next module in the modernization brief, `analysis/$system/MODERNIZATION_BRIEF.md`. When the phase is done, it is `/code-modernization:modernize-harden $system`.